**What the user configures and what Claude builds in a Cowork workspace**

When organizing a stream of work in Claude Cowork, a user can supply guidance for that work, arrange runs that repeat, and point Claude at folders or links. These three are called instructions, scheduled tasks and context. Claude contributes one more component itself, memory, which consists of what it learns from the conversations held there. Together, the three user-configured parts and the one Claude-built part make up a Cowork project.